Picking a Claude model never rules out client-side OpenTelemetry spans. An application might send quick jobs to `claude-haiku-5-5` and harder ones to `claude-opus-5-5`, and both kinds of request can appear nested in its own traces. The feature behind this is SDK tracing in the Anthropic SDK, which is available on all Claude models. Support does vary by platform and API, since Managed Agents is listed on only some platforms, but the model itself is not a limiting factor.